A corporate development team weighing an acquisition gets 3-4 substantive bullets that pull together the rest of the target's profile when it uses the Corp Dev template of the S&P Global tear-sheet skill. These bullets are synthesized observations, so the template requires a clear label saying they are analytical observations and not facts from the data source. They may never be cut from the document. This required part, described as the "analytical capstone" of the tear sheet, is section 8, Integration Considerations.